**Q: During an incident, lots of our Claude web searches came back as `too_many_requests` or `unavailable`. Are we paying the search fee for those?**

No. A web search that fails with an error is not billed. Both codes you mention are web search tool errors: `too_many_requests` means the rate limit was exceeded, and `unavailable` means an internal error occurred. The Claude API still returns a 200 response in these cases and reports the failure in the body as a `web_search_tool_result_error`, so a 200 status doesn't prove that the search succeeded.

For the searches that worked, each one counts as a single use regardless of how many results it returned. A query that brings back two pages and a query that brings back many more are each one use.